**Q: I keep one Console org for client work and another for side projects. Could I send half of my Ultra API credit to each?**

Splitting isn't possible. The monthly API credits from a Max, Ultra, or Team plan go to a single Claude Console organization, so your full $200 Ultra credit lands in whichever one you link. The rule holds in the other direction too: a Console organization can receive credits from only one plan.

Choose the organization where you expect to build, because you can't switch the link yourself. Changing it later means contacting support. Inside the linked organization, everyone with an API key draws from the same balance.